**Expecting silence after an unpause: where the expectation fails**

Mostly, nothing moves when you unpause an agent on a self-hosted Claude Managed Agents server. Its sessions hold until a message arrives or until someone answers an open call, for example a custom tool call or a call needing approval that was still open when the status reached `paused`. A session also moves if one of its workflow runs ends. Immediate activity can come from another source too: the session of a coordinator, which may run the agent's work right away.